An events coordinator's assistant app handles jobs such as "work out the date ten weeks from the kickoff, then remind me." The Python developer behind it has been splitting these into two prompts and pasting the first answer into the second by hand.

Claude tool use can remove that manual step, because Claude can chain several tool calls together to complete a complex task. A tool use block is the part of Claude's message that requests a function call. In the example from the Claude Academy course on Claude with Google Cloud's Vertex AI, Claude's first message held a tool use block for `add_duration_to_datetime`. After receiving that tool's result, Claude continued with another message containing text and a further tool use block for `set_reminder`. The developer supplies both schemas in the `tools` list and has the conversation code return each result to Claude.